**Which OAuth scope should my token have for Claude on Google Cloud?**

*I mint Google access tokens in my own code and the library wants a scope. Is there a Claude-specific one, or should I grab an API key and skip all this?*

Request `https://www.googleapis.com/auth/cloud-platform`. Claude Models on Google Cloud (Anthropic managed), the Claude API run by Anthropic and reached through your Google Cloud project, expects a Google OAuth 2.0 access token with that scope on each request. Put the token in an `Authorization: Bearer` header.

An API key isn't an alternative here. This offering doesn't use API keys, and the Claude Console won't create any for the Anthropic organization that setup made for your project. Leave the `x-api-key` header off your requests.